**In a Zoom Video SDK for Web session, can anyone who held the host role at some point take it back with `reclaimHost()`?**

No. `reclaimHost()` works only for the original host, as the API reference in the Zoom plugin for Claude states. It takes no arguments and is one of six host controls on `VideoClient`.

The other five are `makeHost(userId)`, which makes a user host; `makeManager(userId)`, which makes a user manager; `revokeManager(userId)`, which removes the manager role; `removeUser(userId)`, which removes a user from the session; and `changeName(name, userId?)`, which changes a display name and takes the user ID optionally. All six return an `ExecutedResult`.